**Storing each Skill output under its own filename**

A script that has gathered several file IDs from an Agent Skills response on the Claude Messages API needs a name and the content for each one. In the Anthropic Python SDK, those come from two different Files API calls, and a third call writes the result locally.

```python
client = anthropic.Anthropic()
for file_id in file_ids:
    file_metadata = client.files.retrieve_metadata(file_id=file_id)
    file_content = client.files.download(file_id=file_id)
    file_content.write_to_file(file_metadata.filename)
    print(f"Downloaded: {file_metadata.filename}")
```

`retrieve_metadata` supplies `filename`, `download` supplies the content, and `write_to_file` saves it.